An export script at a manufacturer always stops after 100 conversations. Its loop, reused from another project, checks `has_more`, a field that the Compliance API local session list for Claude Enterprise does not return.

That list, covering sessions on users' machines, paginates forward only with tokens. Send the response's `next_page` value back as the `page` query parameter, and finish when `next_page` is `null`:

```bash
curl -sS -G "https://api.anthropic.com/v1/compliance/apps/sessions/local" \
  -H "x-api-key: $ANTHROPIC_COMPLIANCE_ACCESS_KEY" \
  -H "anthropic-version: 2026-10-21" \
  --data-urlencode "limit=500" \
  --data-urlencode "page=page_AAEfQx7mPdLkq9Rt2VwHbZk"
```

Each response is capped at `limit` results. The default is 100, which explains the symptom, and the maximum is 500. Sessions arrive newest first by `created_at`, with ties broken in a fixed server-side order, so the truncated export had been keeping only the most recent ones.